A payroll manager hears that one task in the company's overseas hiring project belongs to him. He wants to see what has to happen, by when, and what legal intends to ask him.

In the employment-legal plugin of Anthropic's claude-for-legal repository, the international-expansion skill stores each task as an entry under `open_items` in a YAML expansion tracker. Every entry has eight fields:

```yaml
open_items:
  - id: 1
    category: [structure / tax / finance / hr / outside-counsel / compliance]
    item: "[what needs to happen]"
    owner: "[function or person]"
    status: [open / in-progress / done / blocked]
    due: [ISO date or null]
    questions:
      - "[specific question drafted in Steps 2-4]"
    notes: ""
```

He finds his entry by `owner`, reads the task in `item` and checks `due`, which may be null. The `questions` list holds the specific questions drafted in Steps 2-4 of the skill's workflow. The `notes` field starts empty.